# Worked example: tracing one `get_forecast` call in a Go MCP server

This trace follows the `get_forecast` tool of the weather server built with the Model Context Protocol (MCP) Go SDK. The call arrives at the tool's handler, the function that executes its logic:

```go
func getForecast(ctx context.Context, req *mcp.CallToolRequest, input ForecastInput) (
	*mcp.CallToolResult, any, error,
)
```

`ForecastInput` is a typed Go struct with two `float64` fields, `Latitude` and `Longitude`, holding the arguments.

**Step 1.** The handler requests `https://api.weather.gov/points/{latitude},{longitude}` from the National Weather Service. If that fails, it answers "Unable to fetch forecast data for this location."

**Step 2.** It reads `properties.forecast` from the points response. This field holds the address of the forecast itself. An empty value produces "Unable to fetch forecast URL."

**Step 3.** The handler fetches that second URL. A failure here gives "Unable to fetch detailed forecast."

**Step 4.** It checks the list of periods. With none, the answer is "No forecast periods available."

All four messages travel the same way: as an `mcp.TextContent` inside an `mcp.CallToolResult` with `IsError: true`, while the handler's Go `error` stays `nil`.

**Step 5.** At most the next 5 periods are formatted and joined. Here `formatPeriod` renders one period's name, temperature, wind and detailed forecast as text.

```go
var forecasts []string
for i := range min(5, len(periods)) {
	forecasts = append(forecasts, formatPeriod(periods[i]))
}
result := strings.Join(forecasts, "\n---\n")
```

With a response of ten periods, the tool returns the first five. With three, it returns all three.